# Troubleshooting: dictation ends early or comes out wrong in the Claude Code VS Code extension

The Claude Code VS Code extension supports voice dictation with a claude.ai account, except in VS Code Remote sessions such as SSH, Dev Containers, and Codespaces. These entries cover recordings that end before you meant them to and transcripts that don't match your speech.

**`Dictation error: The microphone stopped sending audio`**
Whatever was recognized before the error remains in the prompt box, and the extension does not send it. Click the microphone button to make another attempt.

**A `Dictation stopped` message that names a time limit**
The extension ended the recording. The wording depends on the Claude Code version:

| Cause | Before v2.1.332 | From v2.1.332 |
| :- | :- | :- |
| No recognized words | `Dictation stopped: no speech recognized for 15 seconds` | `Dictation stopped: no speech recognized for 60 seconds` |
| Recording length | `Dictation stopped at its 2-minute limit` | `Dictation stopped at its 10-minute limit` |

The 60-second and 10-minute limits apply while the panel is visible. After you hide the panel, recording ends after 15 seconds with no recognized words or two minutes after you hid it. Recognized words stay unsent in the prompt box, and clicking the microphone button again lets you add more.

**The transcript is garbled or in the wrong language**
English is the default dictation language in Claude Code. To dictate in a different language, set that language in `/config` before you record.